Skipping the build step is possible for a web page that needs Zoom's prebuilt video interface. Two files are loaded from `https://source.zoom.us/uitoolkit/2.3.5-1/`: the stylesheet `videosdk-zoom-ui-toolkit.css` and the script `videosdk-zoom-ui-toolkit.min.umd.js`. The page then takes `window.UIToolkit` and joins a session by supplying a JWT, a session name, a user name and a feature list. This is the CDN usage of the Zoom Video SDK UI Toolkit shown in the Zoom plugin's `ui-toolkit/web` skill.

```javascript
const uitoolkit = window.UIToolkit;

uitoolkit.joinSession(document.getElementById('sessionContainer'), {
  videoSDKJWT: 'your_jwt',
  sessionName: 'my-session',
  userName: 'User',
  features: ['video', 'audio', 'chat']
});
```